# Troubleshooting: a Claude Code command is unavailable to you

**Symptom.** A colleague uses a slash command in Claude Code that you can't find or can't use.

**First check.** Type `/` to see the commands available to you, then compare your version, plan and account with the conditions below.

**`/notifications`**
This command lists notifications for the current session, for instance an expiring login or an MCP server that needs sign-in. Confirm that you are on Claude Code v2.1.348 or later. If you are and the `/` menu still doesn't list it, the reason may be the gradual rollout, since the menu is the way to tell whether it has reached you.

**`/passes`**
It gives friends a free week of Claude Code. Visibility depends on the account: only eligible accounts see it.

**`/privacy-settings`**
With this command you view and update your privacy settings, or obtain a link to them on claude.ai. Check your plan, because availability is limited to subscribers on Pro, Max, and Ultra.

**`/project [id|address|clear] [--save]`**
Its job is to set which claude.ai Project applies to the session's usage reports. Work through the conditions in order:

1. Claude Code is v2.1.345 or later.
2. Feature-flag fetching has not been turned off, since the command requires it.
3. The account is on an Enterprise plan.
4. The organization's data and compliance setup makes it available, because availability on Enterprise plans depends on that setup.